A borderline employee classification, such as a role whose duties test could come out exempt or non-exempt, is left for a human to decide. Claude's assigned part is limited to two things: setting out the applicable rule and marking the question as a close call. This limit appears among the things that `wage-hour-qa` says it does not do. That skill answers wage/hour and employment questions in the employment-legal plugin of Anthropic's claude-for-legal GitHub repository.